The deploy job for a property-listings assistant runs on GitHub Actions and fails to authenticate partway through `terraform apply`. Its author had wired up keyless sign-in by exporting `ANTHROPIC_FEDERATION_RULE_ID` and the related variables.

Those federation environment variables are the cause. With the beta Anthropic Terraform provider (`anthropics/anthropic`) on the Claude API, `terraform apply` connects twice. Where the API accepts an identity token only once, which is the default situation on GitHub Actions, the second connection needs the access token obtained by the first. Only a profile saves that access token; the variables do not.

The fix is to stop relying on those variables and use a Workload Identity Federation profile instead, naming it in `ANTHROPIC_PROFILE`. The saved access token then carries the second connection.